**Which query params are required on `GET /v1/organizations/users`?**

None of them. The Claude API's List Users endpoint accepts five query parameters, and all five are optional:

- `after_id` is a pagination cursor that returns the page right after the given object.
- `before_id` is a pagination cursor that returns the page right before the given object.
- `email` filters by user email.
- `limit` sets the number of items per page, from `1` to `1000`, with a default of `20`.
- `roles[]` keeps only users whose `role` matches one of the supplied values.

A bare request with no query string is valid and returns members of the organization at the default page size.